Wherever a plugin shows up in Claude for Government, it is identified by one string such as `acme-skills`. That string is limited to 64 characters, opens with a letter or digit, and draws only on lowercase letters, digits, hyphens and underscores. It comes from the required `name` field of the package's manifest, which also requires `version` and should carry a brief `description`. The manifest is a UTF-8 JSON object with no byte-order mark, stored at `.claude-plugin/plugin.json`.